**The CA fingerprint command for MCP tunnels**

The CA fingerprint command prints the SHA-256 fingerprint of `ca.crt`, the certificate of the certificate authority (CA) for a Claude Enterprise MCP tunnel that uses your own certificates. Run it with OpenSSL 3 from the directory that holds the file. You then compare its output with the fingerprint listed on the tunnel's page in claude.ai.

```bash
openssl x509 -in ca.crt -noout -fingerprint -sha256 | cut -d= -f2 | tr -d : | tr A-F a-f
```